Trademark, copyright, open source, trade secret, contract and general-advice work by a registered patent agent falls outside the federal patent agent-client privilege, as Anthropic's ip-legal plugin explains it. What the privilege does cover is client communications on matters "reasonably necessary and incident" to prosecuting patents before the USPTO, and the case cited for it is *In re Queen's University at Kingston*. This account of the privilege's scope is given to users who identify as patent agents in the plugin's `cold-start-interview` skill, part of the claude-for-legal repository.